**Q: We bill through Stripe but keep the books in QuickBooks. If a customer shows up late in both, how does invoice-chase avoid nagging them twice for one bill?**

A: The invoice-chase skill in Anthropic's small-business plugin treats this as a known failure mode. When Stripe is enabled and a customer appears both in QuickBooks accounts receivable and in Stripe's overdue list, the two entries may be the same invoice held in two systems. The skill tells Claude to compare invoice numbers first. If no number matches, the next test is amount plus due date. When the result is still uncertain, Claude is told to flag the case to the owner and send only one reminder rather than two.